**Configuring `AnthropicClient`: environment, code, or both**

*In the Anthropic C# SDK, do I have to pass settings in code, or can the client read them from the environment? I'd like to mix the two.*

All three approaches work. For environment-based setup, construct the client with nothing specified, and it is configured from `ANTHROPIC_API_KEY`, `ANTHROPIC_AUTH_TOKEN` and `ANTHROPIC_BASE_URL`:

```csharp
using Anthropic;

AnthropicClient client = new();
```

For manual setup, assign properties in an object initializer:

```csharp
using Anthropic;

AnthropicClient client = new() { ApiKey = "my-anthropic-api-key" };
```

Combining them is supported too, which means some values can come from environment variables while you set others as properties on the `AnthropicClient`.